**Claude Fable and Claude Mythos on Google managed and Anthropic-hosted Foundry**

Claude Fable and Claude Mythos each contribute three versions to adaptive thinking on Microsoft Foundry (hosted on Anthropic) and on Claude Models on Google Cloud (Google managed). The Fable versions are Claude Fable 5.2, Claude Fable 5.1, and Claude Fable 5. The Mythos versions are Claude Mythos 5.2, Claude Mythos 5.1, and Claude Mythos 5. All six use the feature through the Messages API, where the model itself determines whether a given request gets reasoning and how much.